A timestamp and a severity rating sit directly under the title of the report that in-house legal teams get for a developing matter such as a data breach or litigation threat. The time appears on a line labeled "Prepared", and the severity assessment appears on a line labeled "Classification", if it is determinable. The title itself reads "Incident Brief: [Topic]". This header belongs to the output template of `/brief incident`, a mode of the brief skill in the legal plugin of Anthropic's knowledge-work-plugins repository.